# Budget notes: what each resource does and costs in riv2025-long-horizon-coding-agent-demo

Built for the AWS re:Invent 2025 demo, anthropics/riv2025-long-horizon-coding-agent-demo includes an `infrastructure` directory of AWS CDK code that deploys the Claude Code Agent. The repository has since been archived and is unmaintained, and its code is offered as a starting point that is not production-ready. The amounts below are monthly estimates from its infrastructure README, which priced a default configuration (2 vCPU, 8 GB) and an optimized one (1 vCPU, 4 GB, Spot).

**Compute is the largest line.** The stack creates an ECS Fargate cluster and an ECS service that keeps its container always on (`desiredCount: 1`). The README put Fargate at about $85 in the default configuration and Fargate Spot at about $35 in the optimized one.

**Persistent storage comes second.** Files are kept on an EFS file system, estimated at about $15 for 50 GB in either configuration.

**Backups add little.** AWS Backup snapshots EFS daily and keeps snapshots for 35 days, at about $2 in both estimates.

**Logs depend on retention.** CloudWatch Logs came to about $3 by default and about $1 with 3-day retention.

**The secret is the smallest line.** Secrets Manager was estimated at about $0.40 in both cases.

**Image storage is not itemized.** The ECR repository that holds container images is a core resource of the stack, but neither estimate gives it a line.

The totals were about $105 per month for the default configuration and about $53 per month for the optimized one.